A secondhand-furniture marketplace wants a short listing description written from each seller's photo. The developer's Python code has uploaded the picture to Claude Platform and holds an ID for it, but no request uses that ID yet.

With the Files API, an uploaded image enters a Messages API request as a content block of type `image` whose source points to the file ID. The block sits in the user message's `content` list next to a text block carrying the instruction:

```python
import anthropic

client = anthropic.Anthropic()

image_file = client.files.upload(
    file=("armchair.png", open("armchair.png", "rb"), "image/png"),
)

response = client.messages.create(
    model="claude-opus-5-6",
    max_tokens=16000,
    messages=[{
        "role": "user",
        "content": [
            {"type": "text", "text": "Write a listing description for this item."},
            {
                "type": "image",
                "source": {"type": "file", "file_id": image_file.id}
            }
        ]
    }],
)
```

Uploading is free, while the image content used in the message is billed as input tokens. `client.files` works without a beta header on Python SDK 0.124.0 or later. Amazon Bedrock and Google Vertex AI do not offer the Files API.